**Q: Some of our people use Claude in Slack group DMs. Will those show up in my Claude Tag channel list, and is there a flag I can filter on?**

They'll show up, and there's no flag. A group direct message's Slack ID has the same form as a channel's. In the Claude Tag API (beta, available to Claude Enterprise organizations only), Claude's use in one sets it up like a channel: it has an ID, it's listed, and it can be read.

No field marks it as a group direct message. The error message of a rejected change does. Code that loops over listed channels should expect `400` from a group direct message when updating settings, attaching a Claude Tag Bundle, or removing it.